Zoë, an indie game developer, leaves Claude Code working through long refactors while she draws artwork. She wondered whether anything would notice if some script or stray instruction led to her whole unreleased codebase being sent off to another machine.

The relevant part of Claude Code is the auto-mode classifier, which evaluates actions while auto mode is in use. Version 2.1.154, released May 28, 2026, improved the classifier's detection of data exfiltration, meaning data being moved out to somewhere it should not go. The improvement particularly concerned bulk transfers of repository contents, which is the case Zoë had in mind.

The release described better detection and did not promise that every transfer would be caught. It applied to the auto-mode classifier, so Zoë's sessions had to be in auto mode, on a version she could confirm with `claude --version`.